**Code review: a guarded run function ported to the Claude Agent SDK (Python)**

This change moves an expense-approval agent from the OpenAI Agents SDK to the Claude Agent SDK. Its guardrails, the checks on the user's message and on the agent's answer, are now plain functions. `expense_options` is the agent's `ClaudeAgentOptions`.

```python
import re
from claude_agent_sdk import ClaudeSDKClient

def has_dollar_amount_check(user_input: str) -> tuple[bool, str | None]:
    if re.search(r"\$\d+", user_input):
        return True, None
    return False, "I need a dollar amount to process this. Please include one (e.g., '$47')."

def has_decision_check(result: str) -> tuple[bool, str | None]:
    if re.search(r"\b(approv|flag|review)", result, re.IGNORECASE):
        return True, None
    return False, "I couldn't reach a clear approve/flag decision. Please resubmit."

async def run_claude(msg: str) -> None:
    allowed, rejection = has_dollar_amount_check(msg)
    if not allowed:
        print(rejection)
        return
    messages = []
    async with ClaudeSDKClient(options=expense_options) as client:
        await client.query(msg)
        async for event in client.receive_response():
            messages.append(event)
    final = messages[-1].result
    ok, override = has_decision_check(final or "")
    if not ok:
        print(override)
        return
    print(final)
```

**Ordering: approved.** The input check runs before any client opens, so a rejected message never reaches the agent.

**Indexing with `messages[-1]`: approved.** `receive_response()` guarantees that `ResultMessage` is the last event it yields. That makes `messages[-1].result` the final answer, and `messages[-1].session_id` is the session ID if a later change needs it.

**Output check: approved with a note.** Passing `final or ""` gives the check a string to search, and a failed check prints the override message in place of the answer. The stem match is deliberately permissive and should be tightened for production.

**Callers: change requested.** Under the OpenAI Agents SDK, a blocking input guardrail raised `InputGuardrailTripwireTriggered`, imported from `agents.exceptions`, and callers had to catch it. The ported function raises nothing for a message such as "Need approval for the thing". It supplies its own rejection text asking for a dollar amount, so the old `except` clause can be removed from the Claude code path.